Checking permissions later requires knowing a token's scopes, and for Zoom User OAuth tokens the scopes arrive in the token exchange response rather than in API responses:

```javascript
// {
//   "access_token": "...",
//   "token_type": "bearer",
//   "scope": "user:read meeting:write ...",  <-- Store this!
//   "expires_in": 3600
// }
```

An opaque access token cannot yield its scopes afterward, so the app has to put `scope` in its database next to the token on receipt. This guidance comes from the Zoom plugin's Authorization Patterns reference, whose example `getTokenInfo` function throws an error when given such a token.